A TypeScript agent catalogs donated books for a library by calling lookup tools in a loop. It works until Claude refuses a request mid-session. The automatic retry on the backup model then fails with `thread_fingerprint_mismatch`.

Two features are in conflict. The agent uses `betaRefusalFallbackMiddleware()`, the Claude SDK's beta client-side fallback middleware, which changes `model` on a retry and keeps `thread`. A message thread, however, keeps one model. The retry of a continue request therefore asks an existing thread to run on a different model, and it fails.

The fix is to send requests without `thread` when the middleware is in use. If the agent's loop is the tool runner, that takes an explicit step: the tool runner uses a thread by default, so the developer turns off the thread there, even though the application code never mentions one.